**Python snippet to let Claude POST to a host that my Claude Tag Bundle already allows?**

Update the existing domain entry, the rule in the Bundle that allows the host. This uses the Claude Tag API (beta, Claude Enterprise organizations only) and needs an Enterprise Admin API key with the `write:claude_tag` scope in `ANTHROPIC_API_KEY`. The entry's ID is the first argument, and the Bundle's ID goes in `bundle_id`:

```python
import anthropic

client = anthropic.Anthropic()

domain = client.beta.organization.claude_tag.bundles.domains.update(
    "apr_01Tk7mWb4XcQ9dF2yLs8Vn3e",
    bundle_id="capp_011CZkZjLP1cWxj5EtMmdgbq",
    match={"methods": ["GET", "HEAD", "OPTIONS", "POST"]},
)

print(domain.match.methods)
```

The hosts are kept because the request omits them. All four methods are listed because the list you send replaces the stored one. Check the result at `domain.match.methods`.